# Questions from a new Claude Tag admin

These answers are for a member on the Enterprise plan whose custom role includes the **Claude Tag Admin** permission for Claude Tag, Claude's Slack integration.

**Where should Claude Tag appear for me?**
Look under **Products** in **Organization settings**, and refresh the page if it isn't there yet. Custom roles apply only when your role type is **Custom**. That is set on the **Members** page, or in the identity provider if your organization manages member roles there.

**What can I do with bundles?**
You can create them and edit them, including their credentials, domain entries, repository grants, and plugins. You can attach a bundle to a channel, a workspace, or the organization.

**Which settings can I edit?**
Workspace and channel settings at `claude.ai/admin-settings/claude-tag` are yours to change, such as the default model and custom instructions. On-call setup at `claude.ai/oncall` opens for you too.

**How do I see what Claude Tag is spending?**
The Claude Tag section of the Analytics dashboard is at `claude.ai/analytics/claude-tag` and refreshes once a day. For the period you pick, it reports total and projected month-end spend, spend by channel with a CSV export, DM versus channel spend, spend by kind of work, and any promotional credit. Billed amounts already reflect your organization's discount. Access depends on permission to view the organization's Analytics dashboard, and anyone who has it can open the page.

**Can a spend limit be changed from that page?**
No, the analytics page has no controls. Limits are changed on the usage page at `claude.ai/admin-settings/usage/claude-tag`, and each of the two pages links to the other.